# How to prepare key setup instructions for an EFS customer

Suppose your company runs customer traffic on Claude Platform with Enterprise Frontier Safeguards (EFS, in beta), and a customer who holds their own bucket wants their own encryption key too. Anthropic provides an instruction template for you to pass on. It needs three edits first.

1. **Fill in the organization.** Swap every `<ORGANIZATION_UUID>` for the ID of the organization that carries your customers' traffic. Your internal organization is the wrong one. Find the UUID on the Claude Console's organization settings page and leave off the `org_` prefix.
2. **Fill in the customer.** Swap every `<USER_PROFILE_ID>` for that customer's user profile ID, a value such as `uprof_011CZkZCu8hGbp5mYRQgUmz9`.
3. **Add a return address.** State where the customer should send the key details.

The two IDs tie the key to the customer's account with you, and they appear near the top of the template:

```markdown
- Organization ID: <ORGANIZATION_UUID>
- User profile ID: <USER_PROFILE_ID>
```

Both placeholders recur in the AWS KMS key policy block, so search the whole text.

Your customer then makes a new key in their own AWS KMS, Google Cloud KMS or Azure Key Vault account by following the guide for that cloud. The template adjusts how they read that guide. Whenever it asks for an Anthropic organization ID, they enter yours, even if their company has one. They skip the parts headed "In Claude" and anything concerning the Claude Console, because you handle those. Where the guide says to contact Anthropic, they contact you.

After the details come back, you register the key with Anthropic, and Anthropic encrypts certain data at rest with it.